**Q: I saw something called Human Resources in the Claude marketplace. What is it?**

Human Resources is a plugin listed in the Claude marketplace on claude.com, and it is aimed at people operations, the day-to-day work of an HR function. Its listing names five areas that it streamlines: recruiting, onboarding, performance reviews, compensation analysis and policy guidance. The listing also describes the plugin as a way to "maintain compliance and keep your team running smoothly." You add it with the "Add to Claude" button on the plugin's marketplace page. To show how it is used, the listing gives one example prompt each for performance reviews, compensation analysis, onboarding and policy guidance.